The project plan at a gym-coaching app puts "get Anthropic's agreement" last, after two engineering tasks: a home for the gyms' traffic and per-gym identifiers on Claude requests. Both tasks are weeks from done.

The agreement doesn't have to wait for them. Offering zero data retention (ZDR) to end customers, here the gyms, has three prerequisites:

* An organization for end-customer traffic.
* User profile IDs on requests for the end customers being offered ZDR.
* An admin who can accept the terms in the Verification Portal.

A company can get the terms before it finishes the first two, so the team can start now by finding out who is allowed to accept them and how to open the portal. One more planning item: the app's own use of Claude might need an organization separate from the one carrying the gyms' traffic.